To help grain farmers decide when to sell, a developer wants Claude to look up current market news and crunch harvest figures without any handler code in the app. The draft budget multiplies tokens by the model's prices and stops there.

Two server tools on the Claude API fit the job. Server tools run on Anthropic's infrastructure. The web search tool finds information beyond the knowledge cutoff, with cited sources. The code execution tool runs Python and Bash code in a sandboxed container to analyze data and generate files.

The budget is incomplete, because some server tools add usage-based charges on top of tokens, and these two each have their own rates. Web search charges per search performed. The developer should add one line for web search and another for code execution, taking each rate from that tool's usage and pricing information.